**Onboarding a non-EFS end customer on Amazon Bedrock**

*Customer opted out of Enterprise Frontier Safeguards. What do I create, what do I send?*

Create their user profile, the record that identifies an end customer to Anthropic, and leave out the attestation. Then send only the user profile ID with each request and name no Bedrock project. With the Anthropic Python SDK's Bedrock client, that means passing `user_profile_id` and omitting the `X-Amzn-Bedrock-ProjectIdentifier` header that Enterprise Frontier Safeguards (EFS) requests carry:

```python
from anthropic import AnthropicBedrock

client = AnthropicBedrock(aws_region="us-east-1")

message = client.messages.create(
    model="us.anthropic.claude-fable-5-2",
    max_tokens=128,
    messages=[{"role": "user", "content": "Hello"}],
    user_profile_id="uprof_011CZkZCu8hGbp5mYRQgUmz9",
)

print(message.content)
```

Because this example calls a Claude Fable model without EFS, your AWS account's retention mode must be `aws_review` in the Region you use.